**When a fallback attempt inherits fast mode**

Fast mode carries over to a server-side fallback attempt in the Claude Messages API only if two conditions hold: the request itself asks for `fast`, and the organization can use fast mode on the substitute model. Should either fail, an entry that omits the setting gets `standard`, and an explicit `null` gets `standard` as well. These rules come with the `server-side-fallback-2026-07-01` beta header and describe the `speed` field of a `fallbacks` entry.

```json
{
  "speed": "fast",
  "fallbacks": [
    {"model": "<model A>"},
    {"model": "<model B>", "speed": null}
  ]
}
```